A Python service for an investment research desk fetches agreements from public URLs, saves each PDF to a temp folder, and reopens it to read the text before sending it to Claude. The temp files keep piling up.

Anthropic's Python preparation pattern loads the download from memory. `requests.get(url)` fetches the file, `BytesIO` wraps its bytes, and the `pypdf` library extracts each page:

```python
from io import BytesIO
import re

import pypdf
import requests


def get_llm_text(pdf_file):
    reader = pypdf.PdfReader(pdf_file)
    text = "\n".join([page.extract_text() for page in reader.pages])
    text = re.sub(r"\n\s*\d+\s*\n", "\n", text)
    text = re.sub(r"\s+", " ", text)
    return text


response = requests.get(url)
pdf_file = BytesIO(response.content)
document_text = get_llm_text(pdf_file)
```

The first substitution strips page numbers, and the second collapses extra whitespace into single spaces. The resulting `document_text` is ready to place in a Claude API summarization prompt.